**Which subagent got the task, and which one reported back?**

Outbound and inbound traffic between agents can be told apart on the session-level stream (the primary thread) of a Claude Managed Agents multiagent session, a beta feature. When the primary agent assigns work or follows up, the recipient is identified by `to_agent_name` and `to_session_thread_id` on an `agent.thread_message_sent` event. When a subagent delivers a report or asks a question, the sender is identified by `from_agent_name` and `from_session_thread_id` on an `agent.thread_message_received` event. Both event types hold the message itself in `content`.